An interactive agent at a tool-rental business works well by day: it proposes a maintenance booking, a clerk approves it, and it moves on. The owner now wants the same agent running at midnight with the shop empty.

Moved unchanged into a scheduled deployment on self-hosted Claude Managed Agents, it can stall. A timed run may stop to wait for a person, and a wait for approval can hold a worker for an hour.

Two adjustments address this. Give the scheduled agent tools that need no approval. Then use the run's first message to say that nobody is present to answer questions, for example:

```
Review tomorrow's rentals and list the equipment due for maintenance.
Nobody is available to answer questions during this run.
```